A newsletter tool for independent bookshops is about to absorb a rival, taking its customer count from 640 shops to roughly 1,300. Each shop's uploaded writing instructions for Claude live apart from every other shop's.

Those instructions are custom Agent Skills on the Claude API, and the separation comes from giving each tenant its own workspace, the isolation boundary for custom Skills. This design has a ceiling: an organization can have up to 1,000 workspaces by default. The merged customer list exceeds it by about 300.

When tenant isolation needs more workspaces, the account team is the contact, and the developer should raise the request ahead of the migration. Placing two shops in one workspace would stay under the limit but remove the isolation between them, because any API key with access to a workspace can read, use and delete every custom Skill in it.